**Restricting artifact app use across an organization in Claude**

An organization that wants to limit how Claude artifacts draw on connected apps, such as Slack or Google Calendar, can act at the organization level on a Team or Enterprise plan. The person who does this is an owner, who can turn off a setting tied to artifacts' use of those apps for everyone in the organization. For details, see the Artifacts admin guide for Team and Enterprise plans.